A tool call can be denied even though the Python Agent SDK permission callback returned `PermissionResultAllow`. If the message ends with `updatedPermissions may hold at most 4096 updates, rules and directories in all.`, Claude Code judged the result invalid for carrying too many items. The count adds each `PermissionUpdate` to the entries of its `rules` and `directories` lists, so one update with ten rules is eleven items.

```python
count = sum(
    1 + len(u.rules or []) + len(u.directories or [])
    for u in updated_permissions
)
```

The fix is to keep that total in `updated_permissions` at or below 4,096.